The ten `org_sso_*` activity types in the Compliance API cover an organization's single sign-on (SSO) changes. `org_sso_add_initiated` marks the start of SSO setup, and `org_sso_toggled` marks SSO being turned on or off. The connection's state appears as `org_sso_connection_activated`, `org_sso_connection_deactivated` and `org_sso_connection_deleted`. The remaining types are `org_sso_group_role_mappings_updated`, `org_sso_provisioning_mode_changed`, `org_sso_scim_welcome_email_toggled`, `org_sso_seat_tier_assignment_toggled` and `org_sso_seat_tier_mappings_updated`. All ten are accepted by the `activity_types[]` filter of `GET /v1/compliance/activities`, which cannot be combined with `exclude_activity_types[]`.